The release pipeline at a sports statistics site goes red. An engineer's change means that Terraform has to replace one of the Claude Managed Agents resources, and the apply stops with a failure where the swap should happen.

`deletion_protection` is the cause. In the Anthropic Terraform provider, currently in beta, this setting is on by default, and it blocks replacing a protected resource just as it blocks destroying one. The way through takes two applies:

1. Turn `deletion_protection` off on the resource and apply that change by itself.
2. Run the replace, or the destroy, afterwards.

Putting both steps into one run does not help, because protection has to be switched off by a separate apply. The engineer also should not assume that every resource is guarded this way: some types have no `deletion_protection` at all, so the plan deserves a read before each apply.